**Changing the model or `max_tokens` on an existing tool runner**

Switching a beta tool runner to `claude-haiku-5-5` or doubling its `max_tokens` is done on the existing runner in the Anthropic TypeScript SDK. Spread `runner.params` into a replacement object, or pass a function that derives new values from `prevParams`. During a run, `system` and `tools` stay fixed, except on a runner that was created with `thread: false`. The `BetaToolRunner` method for these updates is `setMessagesParams()`.

```ts
runner.setMessagesParams((prevParams) => ({
  ...prevParams,
  max_tokens: prevParams.max_tokens * 2,
}));

runner.setMessagesParams({ ...runner.params, model: 'claude-haiku-5-5', max_tokens: 500 });
```